**CLAUDE.md and new components**

A CLAUDE.md file that names a project's stack and code style lets Claude Code apply them without being told in each request. CLAUDE.md is the Markdown file in the project root that Claude Code reads automatically at session start. Suppose it includes these lines:

```markdown
This is a Next.js 15 app using the App Router, Tailwind, and Drizzle ORM.

- Prefer named exports
```

Ask Claude Code to create a React component, and it already knows to style it with Tailwind and to follow your code conventions.